**A phone browser counts as web in Inference hooks**

A browser page opened on a phone is classed as `"web"` in Claude Enterprise Inference hooks, while an app on a phone or tablet is `"mobile"`. Code editor extensions are `"ide"`, command-line tools are `"cli"`, and desktop apps are `"desktop"`. The field holding these labels is `source.client`. New labels might appear, so an AI security server should fold unknown ones into `null`, as this Python does with a parsed request body named `frame`:

```python
KNOWN = {"mobile", "desktop", "web", "cli", "ide"}
client = frame["source"].get("client")
if client not in KNOWN:
    client = None
```